**How a `PreToolUse` validation script works in Claude Code**

A `PreToolUse` validation script receives hook input from Claude Code as JSON on stdin. Exiting with code 2 blocks the tool call, and otherwise the script exits 0. This Bash script pulls out `.tool_input.command`, exits 2 if `jq` can't read the input, and rejects common SQL write keywords regardless of case. Writes that use none of those keywords get through.

```bash
#!/bin/bash
INPUT=$(cat)

COMMAND=$(echo "$INPUT" | jq -er '.tool_input.command // ""') || { echo "Blocked: can't read hook input" >&2; exit 2; }

if echo "$COMMAND" | grep -iE '\b(INSERT|UPDATE|DELETE|DROP|CREATE|ALTER|TRUNCATE)\b' > /dev/null; then
  echo "Blocked: Only SELECT queries are allowed" >&2
  exit 2
fi

exit 0
```